The value `"schema_enforcement_failed"` appears in `stop_reason` when Claude Opus 5.6 or Claude Sonnet 5.6 generates structured output, meaning output held to a JSON schema, that never matches the schema. The Claude API delivers this as an HTTP 200 and bills for it. Nothing in such a response is usable: `content` can be empty, the JSON can stop short, and any tool calls it holds must not be run. The correct handling is to discard the whole response.